**Claude supplies the destination URL in its tool call. Problem?**

*Risky tool, Claude API, async setup. URL comes in as an argument. Fine to use as is?*

No. Values such as a URL, an address or a payee shouldn't be used straight from Claude's call, because tool output carrying outside text can try to redirect Claude. Take the step's values from your application's own records, in one of two ways:

- **Look it up.** Have the tool accept an ID, then fetch the URL, address or payee from your record for that ID.
- **Check it.** Compare the value Claude sent against a list that you keep.

A refund tool built the first way takes only the refund's ID and reads the payee from your record.